# Four misconceptions about starting a Managed Agents session

These corrections apply to Claude Managed Agents in the TypeScript SDK, whose calls live under `client.beta`.

**"One call is enough to begin."** Three are involved. `client.beta.environments.create` and `client.beta.agents.create` produce an environment and an agent, and `client.beta.sessions.create` links them. A session cannot start without an existing agent, so the agent is created first.

**"The toolset is all on or all off."** The `default_config` field sets the baseline and `configs` adjusts individual tools. The agent below has the toolset enabled with both web tools disabled:

```typescript
const agent = await client.beta.agents.create(
  {
    name: "Coding Assistant",
    model: "claude-opus-5-6",
    tools: [
      {
        type: "agent_toolset_20260401",
        default_config: { enabled: true, permission_policy: { type: "auto" } },
        configs: [
          { name: "web_fetch", enabled: false },
          { name: "web_search", enabled: false },
        ],
      },
    ],
  },
);
```

Its `auto` permission policy lets a call pause for approval. Answer `deny` when nobody is watching the run, and never approve every pause.

**"A minimal session repeats the model and tools."** It passes an agent reference, an environment ID and `async_tools`:

```typescript
const session = await client.beta.sessions.create(
  {
    agent: { type: "agent", id: agent.id, version: agent.version },
    environment_id: environment.id,
    async_tools: { type: "enabled" },
  },
);
```

Once awaited, the result exposes `session.id` and `session.status`.

**"The trace link is identical for every API key."** You assemble it as `https://platform.claude.com/workspaces/default/agents/sessions/${session.id}`, but `default` holds only for keys in the Default workspace. Substitute the workspace ID when the key belongs elsewhere.